**`ZoomSDKManager` (C++/CLI): declaration and private members**

`ZoomSDKManager` is the C++/CLI wrapper class that the Zoom plugin's UI Integration Guide uses to connect a C# WinForms app to the native Zoom Video SDK. It is declared as `public ref class ZoomSDKManager` and keeps native types hidden behind two private `void*` members. `m_pVideoSDK` holds the SDK, and `m_pSessionHandler` holds the native callback handler.

```cpp
// ZoomSDKManager.h (C++/CLI)
public ref class ZoomSDKManager {
private:
    void* m_pVideoSDK;              // Hide native types
    void* m_pSessionHandler;        // Native callback handler
```